A founder who wants to list a product, bring in coupons from a billing system, publish a deal, back it with verified proof points such as monthly recurring revenue (MRR) or uptime, and handle reviews has a Claude marketplace plugin that claims to cover each step. The listing that makes this claim belongs to Dealpuffin, which says it does these things through its own skill and a remote MCP (Model Context Protocol) server.